The position of middleware in the Anthropic SDK is between the SDK and the HTTP client, and it lies inside the SDK's retry loop. Middleware is developer code that runs before a request is sent and after the response is received. Because of this placement, the whole chain executes for the first attempt and again for each automatic retry. A logging middleware therefore writes its output once per attempt, and a timing middleware records one measurement per attempt, even though the application made a single API call.